`poll_status` is an object on a Claude API federation issuer, the record of a registered external OIDC identity provider returned as `BetaFederationIssuer` by the beta Get Federation Issuer endpoint. It contains three fields: `consecutive_failures`, `last_fetched_at` and `next_poll_at`. An example response shows a number for the first and timestamps for the other two:

```json
"poll_status": {
  "consecutive_failures": 0,
  "last_fetched_at": "2019-12-27T18:11:19.117Z",
  "next_poll_at": "2019-12-27T18:11:19.117Z"
}
```